**`prefix_mismatch_behavior` unset or `null`**

When `thinking.block_binding.prefix_mismatch_behavior` (a beta setting under `thinking-binding-controls-2026-08-01`) is absent or `null`, the model receiving the request determines the result of a failed prefix check. That check tests whether content before a returned thinking block is unchanged. On the Claude API:

- **400 error:** Claude Fable 5.2, Claude Mythos 5.2, Claude Mythos 5.1, Claude Opus 5.6, Claude Sonnet 5.6.
- **400 error or no error:** Claude Fable 5.1, Claude Opus 5.5, Claude Sonnet 5.5, Claude Haiku 5.5.

Message Batches API items are an exception: with the setting unset, they get no error, and the API can drop the failing blocks.